**Q: What did Claude Tag actually ship for Tennr?**

According to Anthropic's September 2026 article, Tennr's team shipped 15+ tickets to its internal offer portal in roughly a month through Claude Tag, which brings Claude into Slack. These included a benefits deep-dive section built from an uploaded PDF one-pager, a "Sign your offer here" banner linking to Dropbox Sign, target bonus fields, and self-service admin controls. Claude locked down a publicly exposed copy API the same day it was flagged. It fixed an Ashby import bug that kept resetting equity on live offers and propagated the corrected values. When a separate bug briefly showed candidates' variable comp incorrectly, Claude posted a channel-wide notice with the affected window and remediation without being asked.